Reid Robinson, Lead Product Manager of AI at Zapier, uses Claude with Zapier's Model Context Protocol (MCP) integration for strategic intelligence gathering. When preparing for industry events, he asks Claude to research attendees using Zapier's CRM and web search capabilities. Anthropic's Claude Enterprise case study says this gives him instant context about customers and prospects that he would not otherwise know.